**Who receives the content of an incognito chat**

An incognito chat in Claude Desktop on third-party platforms (3P) stays out of the user's history and search, but it still sends data off the device. The organization's inference provider gets what any chat sends. A connector gets the calls that Claude makes to it. The organization's OpenTelemetry collector, by contrast, gets nothing about incognito chats. These chats are available in Claude Desktop 20.10192.0 or later when `incognitoChatsEnabled` is `true`.